# Decision Guide: Who Reviews a Reconciling Item?

The reconciliation skill in the finance plugin of Anthropic's knowledge-work-plugins repository offers an example escalation table for reconciling items, the differences found when a general ledger balance is compared with a subledger, a bank statement or third-party data. Its figures are illustrative. The skill says each organization should set its own thresholds from its materiality level and risk appetite. With the example values, the questions run as follows.

**Is any difference still unreconciled?** The amount does not matter. The table's entry reads "Cannot close — must resolve or document".

**How large is the single item?** Above $10,000 it goes to supervisor review, and above $50,000 it goes to controller review.

**How large are all items together?** A total above $100,000 calls for controller review.

**How old is the item?** Past 60 days a supervisor follows up. Past 90 days the controller or management reviews it.

**Has the trend been growing?** Growth over 3 or more consecutive periods prompts a process improvement investigation.

The two age triggers line up with the upper half of the skill's aging analysis. There, an item of 61-90 days is labeled Overdue, and escalating it means notifying a supervisor and documenting the investigation. An item of 90+ days is labeled Stale and is escalated to management, since it may need a write-off or an adjustment.

The skill does not give financial advice, and it calls for review by qualified financial professionals before a reconciliation is signed off.